**Where's the credential ID in Claude Tag credential events, and why does the rotated event have two ID fields?**

For `ccr_agent_proxy_credential_created`, `ccr_agent_proxy_credential_updated`, and `ccr_agent_proxy_credential_deleted`, the Activity Feed puts the Bundle credential's `id` in `credential_id`.

`ccr_agent_proxy_credential_rotated`, recorded when a secret is replaced outside the Claude Tag API, reports both sides of the change. `previous_credential_id` holds the `id` before the replacement, and `credential_id` holds the `id` after it. To follow one credential over time, link the earlier value to the later one through this event. The Claude Tag API is in beta and available only to Claude Enterprise organizations.